**What exactly becomes readable when I grant Security Center access?**

*Before I add a few people to the Security posture page in claude.ai, what text can they read? I assume Owners see more.*

For comments, Owners see nothing extra. A member's role doesn't change which comments the page displays, so anyone you give **Can view** or **Can manage** (the settings in a custom role's **Security posture** row) sees every comment an Owner sees.

That covers comments other members saved, and comments saved before the new member had access. It also covers what the page calls "reasons", meaning comments on an accepted risk for an automatic control or an information-only control.

Granting either setting gives access to all of these comments, so review who is in the group before you assign the role.